**Q: Same prompts, same templates, but input token usage jumped after we left a pre-Opus 4.7 model for Claude Fable 5. Bug?**

A: No, that is the tokenizer, the component that splits text into tokens. When Claude Fable 5 and Claude Mythos 5 launched on June 9, 2026, both used the tokenizer introduced with Claude Opus 4.7. Compared with models older than Claude Opus 4.7, identical text produced roughly 30% more tokens.

That 30% was an approximation. The exact increase depended on the content and on the shape of the workload, so your jump may be larger or smaller. The recommended way to get real numbers was to send your actual prompts to the token counting API with `model: "claude-fable-5"`, which measured them under the new tokenizer.